`BetaUsage` is the object in the Claude beta Messages API that reports what a request used. It has twelve fields:

```
cache_creation
cache_creation_input_tokens
cache_read_input_tokens
fallback_credit
inference_geo
input_tokens
iterations
output_tokens
output_tokens_details
server_tool_use
service_tier
speed
```

Two of them, `input_tokens` and `output_tokens`, are plain numbers and are never null. The other ten fields are each declared as a value or null, so code that reads `BetaUsage` has to allow for a null in any of those ten.